Structured output, meaning a Claude response shaped by a schema, has two entry points in the `anthropic` Python SDK 1.x. `output_config={"format": {...}}` carries a raw JSON schema dict. `output_format=SomeModel` carries a type, either a Pydantic model or a class, and works on the `parse()`, `stream()` and `tool_runner()` helpers and on the non-beta `messages.count_tokens()`. Those helpers take nothing but a type in `output_format`.

```python
# Raw schema dict
client.beta.messages.create(..., output_config={"format": {"type": "json_schema", "schema": Invoice.model_json_schema()}})

# Type
client.beta.messages.parse(..., output_format=Invoice)
```